A customer-managed key (CMEK) stays with its workspace permanently once attached in the Claude Console. This key, held in your own key management service and used by Anthropic to encrypt your data, can't be detached, and a different key can't be swapped in. Rotation of the key material inside that same key is supported. On Claude Platform, using another key means creating a new workspace.